**Q: Our payments engineers need tighter connector access in Claude Enterprise than the rest of Engineering. What's the right way to fence them off?**

Give them their own group with its own role, and keep them out of the broad Engineering group. Claude Enterprise gives a member of several groups the union of every group's role, so a restrictive group layered on top of Engineering removes nothing, and those engineers would still inherit its broad connector access. A dedicated group, such as `payments-eng`, works when the payments engineers sit there instead of in Engineering, so they get only the permissions they need. The same approach holds any tighter boundary: a separate group, and no membership in the broad group carrying the sensitive permission.